**Accuracy matters more than disk space in my Claude retrieval project. Is there a Voyage AI setting I must turn on for full-precision vectors, and what are the integer alternatives if I change my mind?**

Nothing needs turning on. The `output_dtype` parameter, which sets the data type of returned embeddings, defaults to `float`. Each embedding then arrives as a list of 32-bit (4-byte) single-precision floating-point numbers, the format with the highest precision and retrieval accuracy.

Should you later want smaller vectors, supported Voyage AI models offer two 8-bit (1-byte) integer formats. With `int8`, values run from -128 to 127; with `uint8`, they run from 0 to 255. Going from 32-bit floats to 8-bit integers cuts storage, memory and costs by 4x.